**How do I tell Claude Desktop which organization to migrate into?**

*What value turns on the import to Claude Enterprise, and do I wrap it in braces or quotes?*

Whether everyone moves or users switch, set `importThirdPartyHistoryIntoOrgUUID` to the **Organization ID** from **Organization settings > Organization and access**. Use no braces, and no quotation marks in the stored registry or profile value.

On Windows, run this in an elevated PowerShell window:

```powershell
reg add "HKLM\SOFTWARE\Policies\Claude" /v importThirdPartyHistoryIntoOrgUUID /t REG_SZ /d "YOUR-ORGANIZATION-UUID" /f
```

On macOS, add it to a custom settings payload for the preference domain `com.anthropic.claudefordesktop`:

```xml
<key>importThirdPartyHistoryIntoOrgUUID</key>
<string>YOUR-ORGANIZATION-UUID</string>
```